Thousands of controls spread over multiple cloud providers made hand-written remediation instructions impractical to maintain at scale for the team at Vanta, a trust management company. Meanwhile, according to VP of Engineering Iccha Sethi, customers whose compliance tests failed did not know how to fix them, and their security and compliance postures were compromised as a result. Those two problems led Vanta to build an AI-powered remediation system that uses Claude.